`anthropic_telemetry_destination` is a resource in the Anthropic Terraform provider that represents an OpenTelemetry destination. It describes four things: an OTLP/HTTP endpoint (the OpenTelemetry Protocol over HTTP), the request headers sent with every delivery to that endpoint, what the exported spans contain, and which workspaces the destination covers. Each destination belongs to an organization. The spans from a workspace go to every enabled destination that covers that workspace.